Switching the model, rewriting the prompt or adjusting the tools of the agent in the Linear × Claude Managed Agents quickstart starts with an edit to the agent's own file. Applying that edit produces a new version of the existing agent, and every file tracked by the `claude-lock.json` lockfile gets reconciled along the way. The command for this step is `ant apply` on its own, without the `agents environments` arguments used at first creation.